**Q: Which inference settings can land in `identity_settings_changed`?**

On a `claude_desktop_deployment_configuration_updated` activity, which the Compliance API returns from `GET /v1/compliance/activities` when an administrator creates or replaces the Claude Desktop deployment configuration, `identity_settings_changed` covers these inference settings:

- the provider itself (`inference.provider`) and its region
- the Vertex AI project
- the Azure AI Foundry resource and tenant
- the Bedrock sign-in account, role and region
- the credential kind
- the AWS region handed to a credential helper program
- the OAuth / OIDC / workforce client ids, audience and billing project

A setting appears by its path when the update added, changed or removed its value; the value is never included. The inference endpoint URL is reported separately, in `endpoint_changes`.